After an upgrade, an auction house notices that its valuation agent costs more per lot, although it reads the same sale pages as before. A few long sessions also end abruptly.

Two changes in self-hosted Claude Managed Agents 0.20.0 fit these symptoms. Every call to the `web_fetch` tool gained an extra model request, and the inference provider bills for it, so an agent that opens many pages per lot pays more. Separately, each model request became able to carry up to 256 KiB more of the input schemas of MCP tools, the tools that connected MCP servers supply. When a request overflows the context window, the session ends.

The auction house should plan for the added fetch cost and trim the agent's tools, enabling only the MCP tools that valuation work needs.